Whether the target is a whole website or one page decides which Firecrawl command fits in Claude Code. To crawl an entire site and extract its content, a user of the Firecrawl plugin runs:

```
/firecrawl:crawl
```

To get a single webpage back as clean markdown, the matching command is the scrape command:

```
/firecrawl:scrape
```